A university IT group is building a room-booking bot on Microsoft Foundry (hosted on Azure). Questions are short, and testing at `low` effort still felt slow, so the group wants a Claude model that starts its answer straight away.

Turning off thinking does that, through `thinking.type` on the Messages API. With Azure hosting, six models support it: Claude Opus 5, Claude Opus 4.8, Claude Sonnet 5.5, Claude Sonnet 5, Claude Haiku 5.5 and Claude Haiku 4.5. Microsoft Foundry (hosted on Anthropic) has a longer list that adds Claude Opus 4.7, Opus 4.6, Opus 4.5 and Sonnet 4.6, so the hosting option determines the choices.

For Claude Haiku 5.5 or Claude Opus 5, send `disabled`. For Claude Sonnet 5.5, send `between_tools`. All three allow it only at `high` effort or lower.